Priya maintains a plugin for her team's Rails codebase. She edits one of its files on disk, quits Claude Code, starts it again, and checks the result. After a dozen rounds, the restarts cost her more time than the edits.

Claude Code has a command for this. Typed inside the session, `/reload-plugins` applies pending plugin changes to the running session with no restart. A change counts as pending when, since the session started, a plugin was installed, updated, enabled, disabled, or edited on disk. Priya's file edits fall under the last case, so she saves, switches to Claude Code, and types the command. Its full form is:

```text
/reload-plugins [--force]
```

The optional `--force` flag matters when a reload would add or remove a plugin MCP server or the `LSP` tool and invalidate the prompt cache. Claude Code holds such a reload back until it is forced.